**`allowed_domains` compared with `blocked_domains`**

An agent defined with the `anthropic_beta_agent` resource, part of the public-beta Anthropic Terraform provider, configures its web search tool in the block `tools.agent_toolset_20260401.configs.web_search`. That block has five attributes, all optional: `allowed_domains`, `blocked_domains`, `enabled`, `permission_policy` and `user_location`. The first two filter search results by host.

| | `allowed_domains` | `blocked_domains` |
|---|---|---|
| Type | List of String | List of String |
| Effect | Returns only results whose host is a listed domain or a subdomain of one | Never returns results whose host is a listed domain or a subdomain of one |
| Sample entry | "docs.example.com" | "ads.example.com" |
| Maximum entries | 64 | 64 |
| Empty list | Rejected | Rejected |
| Cannot be combined with | `blocked_domains` | `allowed_domains` |

The main difference is the direction of the filter. With `allowed_domains`, the list is the set of hosts that results may come from. With `blocked_domains`, the list is the set of hosts that results may not come from. A single `web_search` configuration can use one of these attributes but not both.

Entries follow the same format in either list. Each is a plain hostname with no scheme and no port, although an optional path suffix is accepted. Both filters match subdomains of the listed domains as well as the domains themselves. When a list would have nothing in it, the correct move is to omit the field, because the empty list is rejected.